Activities of type `compliance_api_accessed` are the Compliance API's log of its own use, emitted by most calls to it. Ingest them into your SIEM (security information and event management system) together with the other activity types, so that it records who queried compliance data and when. The log is incomplete: some calls, including ones that succeed, leave no activity in the Activity Feed. A gap therefore does not show that nobody queried compliance data.